**Q: Is there a test or anything to show for finishing Claude Academy's AI course for pK–12 teachers? I figured it was just lessons.**

The course offers more than lessons. "AI Fluency for pK–12 Educators" on Claude Academy includes both a quiz and a completion badge. They appear at the end of the course outline, where the entries read "Course Quiz" and "Completion badge". Both are listed after "Closure and enrichment", the lesson in the final part of the course, which is itself titled "Conclusion and badge". So in addition to its lessons, this 10-lesson Claude Academy course has a quiz to take, and it has a badge for completion.